Error `-32602`, HTTP `401`, `isError: true` and error `-32021` are the refusals that an MCP server handling Claude connector uploads (experimental `io.modelcontextprotocol/files` extension) must give without running the tool. Each check begins with a new first call.

- `-32602`: a changed argument, another user, or a `requestState` with one letter changed in the middle or 10 places from either end.
- `401`: no token, or a made-up one.
- `isError: true`: no upload, or bytes of another size.
- `-32021`: no `upload` in the first call's declaration.